**Worked example: tightening a Claude Code MCP allowlist in three steps**

An administrator edits `allowedMcpServers`, Claude Code's list of permitted MCP servers, and tests two servers after each edit. One is an HTTP server named `github`. The other is a stdio (local, command-launched) server also named `github`, which runs `["node", "server.js"]`. Neither belongs to a group that skips the allowlist check.

**Step 1: names only.**

```json
{ "allowedMcpServers": [ { "serverName": "github" } ] }
```

Both servers load. The HTTP server matches by name, and so does the stdio server, whatever it executes, since this list says nothing about commands.

**Step 2: add a command.**

```json
{
  "allowedMcpServers": [
    { "serverName": "github" },
    { "serverCommand": ["npx", "-y", "@modelcontextprotocol/server-filesystem", "."] }
  ]
}
```

The results now differ. For stdio servers, Claude Code honors a name only while the allowlist has no `serverCommand` entries. One exists, so the local server must match a command exactly; `["node", "server.js"]` isn't listed and is blocked despite its name. The HTTP `github` server still loads, because the list has no `serverUrl` entries and the name continues to count for remote servers.

**Step 3: drop the name.** With only the `serverCommand` entry left, the HTTP server has nothing to match and is blocked, as an HTTP server called `my-api` would be. Of the stdio servers, only one running the exact filesystem command is allowed.

The mirror case also holds. A list made up solely of `serverUrl` entries blocks stdio servers with any command, since it offers them neither a name nor a command to match.